`client.beta.organization.rbac_groups.create` is the Python SDK call that makes a new group for a Claude Enterprise (claude.ai) enterprise. It maps to `POST /v1/organizations/rbac_groups` in the Admin API and takes a `name` between 1 and 255 characters long. The resulting group has neither roles nor members. Authentication uses an Enterprise Admin API key carrying the `write:rbac_groups` scope, and Claude Console organizations have no access to group endpoints.

```python
import anthropic

client = anthropic.Anthropic()

group = client.beta.organization.rbac_groups.create(name="Engineering")

print(f"id: {group.id}")
print(f"name: {group.name}")
```